A litigation manager at a logistics firm knows that one memo hurts the company's position. He is tempted to leave it out of the witness questioning and hope the topic stays quiet.

The `/deposition-prep` skill, in the litigation-legal plugin of Anthropic's claude-for-legal GitHub repository, gives such a fact its own section. The skill treats bad facts as ones the witness will be asked about anyway. The outline template states the aim:

```markdown
## III. [Bad fact topic]

**Goal:** Get the witness's explanation of [bad fact] on our terms before they're prepped for trial.

[Same structure]
```

"Same structure" refers to the good-fact section: documents listed by Bates number, description and why each matters, then a sequence of closed questions. The goal is what differs. The deposing side wants the witness's explanation on its own terms before the witness has been prepped for trial.